Before designing rules for an agent's outgoing calls, a product engineer named Elif wants to see what information arrives with each one and what answers she may give.

With `srt-proxy` from Anthropic Sandbox Runtime, her rules live in a separate process, the decider. For each request the proxy sends a `req` frame and waits for a `verdict` whose `action` is `allow`, `deny` or `need_body`.

```json
{
  "t": "req",
  "id": 7,
  "method": "POST",
  "host": "api.example.com",
  "port": 443,
  "hostHeader": "api.example.com",
  "sni": "api.example.com",
  "path": "/v1/things",
  "query": "limit=10",
  "headers": { "content-type": ["application/json"], "accept": ["*/*"] }
}
```

Ids start at 1 and strictly increase. `host` and `port` are the CONNECT target, or the absolute URI's on the plain path, in canonical form: lower-case, with no trailing dot. `hostHeader` is present when the client sent it. `headers` maps each lower-case name to its values in order, with `Host` apart.